A paralegal who has just joined a small IP firm is asked to open new client files, check which one is current and put finished ones away. He wants one short list of what to type.

In the ip-legal plugin from Anthropic's claude-for-legal repository, a single command manages matter workspaces, which keep each client's context separate. Its arguments are `<new | list | switch | close | none> [slug]`, where the slug is the matter's short name:

```
/ip-legal:matter-workspace new <slug>
/ip-legal:matter-workspace list
/ip-legal:matter-workspace switch <slug>
/ip-legal:matter-workspace close <slug>
/ip-legal:matter-workspace none
```

`new` creates a workspace after a short intake. `list` shows the matters with their status and an active flag. `switch` sets the active matter, and `close` archives one. `none` detaches from any active matter so that work continues at practice level only. The `list` and `none` forms take no slug.